**Code review: a presentation request with a missing tool**

A pull request adds presentation generation using Agent Skills on the Claude Messages API, in Python:

```python
response = client.messages.create(
    model="claude-opus-5-6", max_tokens=16000,
    container={"skills": [{"type": "anthropic", "skill_id": "pptx", "version": "latest"}]},
    messages=[{"role": "user", "content": "Create a 3-slide presentation on X"}],
)
```

**Required change.** The request selects a skill but gives it no means of running. Skills execute through code execution in the container, so each request needs the code execution tool as well as the `container` skills list. The corrected call is:

```python
response = client.messages.create(
    model="claude-opus-5-6", max_tokens=16000,
    container={"skills": [{"type": "anthropic", "skill_id": "pptx", "version": "latest"}]},
    tools=[{"type": "code_execution_20260521", "name": "code_execution"}],
    messages=[{"role": "user", "content": "Create a 3-slide presentation on X"}],
)
```

**Author's question: should this move to `client.beta.agents`?** No. That namespace, along with `sessions` and `environments`, belongs to Managed Agents. On the Messages API, skills are switched on through `container` next to the code execution tool, and the plain, non-beta `client.messages.create(...)` already in the pull request is correct.

**Missing step.** The change never retrieves the output. Generated files such as `.pptx` or `.xlsx` land inside the container, and the response identifies each one by a file ID. Add a call to `client.files.download(file_id)`, or `GET /v1/files/{id}/content`, both of which belong to the Files API.

**Suggestion.** If users will later pick among skills, `GET /v1/skills` lists the ones available and requires no beta header. Anthropic's pre-built skills, each a package of instructions and files that Claude loads when relevant, include `xlsx`, `pdf` and `docx` besides `pptx`.